**Q: Where do I see which tier we're on? Claude API.**

Go to Settings > Limits, which shows your organization's current usage tier. The usage tier is the level, Tier 1 through Tier 4, that determines your Claude API organization's rate limit and its monthly spend limit. What you see there can change over time, since the tier goes up automatically as your organization reaches certain thresholds while using the API. If you looked a while ago and have used the API since, look again to get the current value. For more information about rate limits themselves, read the Rate limits page in the Claude docs.